While drawing up an inventory of everything the company's agents can call, an IT administrator reaches a newly connected session recording product. He wants the complete set of calls related to privacy, spelled exactly.

The product is Subtext, session replay built for AI agents and listed in the Claude marketplace. Its connector has nine privacy tools. Five carry only the `privacy-` prefix:

- `privacy-create`
- `privacy-delete`
- `privacy-list`
- `privacy-promote`
- `privacy-propose`

Two have `url` in the name, `privacy-url-list` and `privacy-url-create`. Two more have `network` in the name, `privacy-network-list` and `privacy-network-create`.

Subtext says it offers agents precision tools to mask or exclude sensitive fields, along with DLP scanning tools over MCP. The administrator records all nine names, separately from the connector's six `review-` tools.